`static void main()` follows the imports directly in `QuickStart.java`, the Claude API quickstart for the Anthropic Java SDK, with no class declared around it. Four imports precede it: `AnthropicOkHttpClient` from `com.anthropic.client.okhttp`, plus `Message`, `MessageCreateParams` and `Model` from `com.anthropic.models.messages`. Output is written with `IO.println`. The quickstart requires JDK 25 or later.

```java
import com.anthropic.client.okhttp.AnthropicOkHttpClient;
import com.anthropic.models.messages.Message;
import com.anthropic.models.messages.MessageCreateParams;
import com.anthropic.models.messages.Model;

static void main() {
    var client = AnthropicOkHttpClient.fromEnv();
    var params = MessageCreateParams.builder()
        .model(Model.CLAUDE_OPUS_5_6)
        .maxTokens(1000)
        .addUserMessage("What is hydropower?")
        .build();
    Message message = client.messages().create(params);
    for (var block : message.content()) {
        block.text().ifPresent(textBlock -> IO.println(textBlock.text()));
    }
}
```